**TS folks: I tried importing all the browser hook types from one Anthropic SDK path and it failed. What does a correctly typed override look like?**

The types come from two paths. For the beta browser toolset in Anthropic's TypeScript SDK:

```typescript
import type { BetaToolsetCallContext } from "@anthropic-ai/sdk/helpers/beta/toolsets";
import type {
  BetaBrowserMemberInput,
  BetaBrowserMemberName
} from "@anthropic-ai/sdk/resources/beta";

class LoggedBrowser extends MyBrowser {
  protected override async execute(
    ctx: BetaToolsetCallContext,
    name: BetaBrowserMemberName,
    input: BetaBrowserMemberInput
  ) {
    const result = await super.execute(ctx, name, input);
    console.log(ctx.toolUse?.id ?? "-", name);
    return result;
  }
}
```

The context type lives under `helpers/beta/toolsets`, while the name and input types live under `resources/beta`. `MyBrowser` is your driver class, and `ctx.toolUse?.id` gives the call ID. This override makes every member (browser action) count as implemented, so disable the ones you can't serve using `configs`.